A logistics software vendor sends Claude traffic through Amazon Bedrock and through Claude Models on Google Cloud (Google managed). It already has an organization on Claude Platform on AWS and would like to register its freight-broker customers there.

That is allowed. To attribute requests to end customers, the vendor creates user profiles, and on these two platforms the profiles live in an Anthropic organization on another platform. The usual home is the Claude API, but an organization on Claude Platform on AWS can create them instead.

The cost of that choice is visibility. On Claude Platform on AWS, the enforcement fields of a user profile don't always report restrictions or bans. Both Amazon Bedrock and the Google-managed platform can refuse requests for a profile with an open restriction or ban, so a broker's requests could be refused without those fields showing why. Choose before linking, since you can't unlink an account or project yourself.